**Making a large IP allowlist change through the Claude API**

A single replace of an organization's IP allowlist can add and remove no more than 450 ranges in total. Adding 300 ranges while removing 200, for example, comes to 500 and is over the cap, so that change needs to be split across more than one request. Sending it all at once to the beta Replace IP Allowlist endpoint, `POST /v1/organizations/ip_allowlist`, returns HTTP 400 with the code `ip_allowlist_too_many_changes`.